**Q: I want Claude Code to dig through a pile of logs and just give me the conclusion, without cluttering my main conversation. What should I use?**

A: Use a subagent, an isolated assistant for a side task. At session start Claude Code loads the subagent's name, description and tool list, while its body loads only when it is called via the Agent tool. The subagent runs in its own isolated context window, and only its final message, a summary plus metadata, returns to the main session.

Anthropic recommends subagents for running work in parallel and for side tasks that should run in isolation. Its examples are deep search, log analysis and a dependency audit.